# Questions and Answers: Error Codes and Frame Callbacks in the Zoom Video SDK for Windows

These answers draw on the Windows API reference shipped with the partner-built Zoom plugin in anthropics/knowledge-work-plugins. Error names are members of the `ZoomVideoSDKErrors` enum, shown without their `ZoomVideoSDKErrors_` prefix.

**A log shows 1002 or 1003. What are they?**
Both are authentication errors, which occupy the 1000+ range. Code 1002 is `Auth_Empty_Key_or_Secret` and 1003 is `Auth_Wrong_Key_or_Secret`. The rest of the range is `Auth_Error` (1001), `Auth_DoesNot_Support_SDK` (1004) and `Auth_Disable_SDK` (1005).

**Which codes name passwords?**
Among the 3000+ session errors, `Session_Need_Password` is 3008 and `Session_Password_Wrong` is 3009.

**What else is in the session range?**
It opens with `Session_Join_Failed` (3001), `Session_No_Rights` (3002), `Session_Already_In_Progress` (3003) and `Session_Dont_Support_SessionType` (3004). `Session_Reconnecting` is 3005, `Session_Disconnecting` is 3006 and `Session_Not_Started` is 3007. The last two are `Session_Remote_DB_Error` (3010) and `Session_Invalid_Param` (3011).

**Where does a raw video frame arrive?**
`IZoomVideoSDKRawDataPipeDelegate` delivers it through `onRawDataFrameReceived(YUVRawDataI420* data)`. The delegate's second callback, `onRawDataStatusChanged(RawDataStatus status)`, reports `RawData_On` or `RawData_Off`.

**What can the frame say about itself?**
`YUVRawDataI420`, the raw video frame interface, reports its size, rotation, source ID, timestamp and an `IsLimitedI420()` flag. Rotation is one of 0, 90, 180 or 270.

```cpp
void onRawDataFrameReceived(YUVRawDataI420* data) override {
    unsigned int w = data->GetStreamWidth();
    unsigned int h = data->GetStreamHeight();
    unsigned int rot = data->GetRotation();
    unsigned long long id = data->GetSourceID();
    unsigned long long ts = data->GetTimeStamp();
    bool limited = data->IsLimitedI420();
}
```

**Is the frame reference counted?**
The interface includes three reference-counting methods: `CanAddRef()`, `AddRef()` and `Release()`.